The Claude Code model catalog is signed picker metadata that Claude Desktop on third-party (3P) requests from `downloads.claude.ai`. The app doesn't need the catalog in order to run. The request isn't limited to standard installations either: devices installed with the offline installer, the variant whose package already includes the VM workspace bundle and the Claude CLI binary, ask for the catalog too.